Priya, a data engineer on a paid Claude plan, has a pipeline migration too big for one sitting and wants the strongest model her coding assistant offers. She isn't sure whether her subscription's normal allowance covers it.

Claude Fable models are the most capable models in Claude Code, and their billing depends on the account. Depending on the plan and seat tier, Fable usage can bill to usage credits instead of drawing on the plan's included limits.

She can check before she commits by opening the model picker, running `/model` with no argument:

```text
/model
```

If the Fable row reads "Requires usage credits", Fable work on her account bills to usage credits rather than to her included limits. A colleague on another plan or seat tier may not see that label, because it appears only when Fable bills this way.